**Reliable mouse interactions in the claude-quickstarts browser demo**

Getting mouse interactions to work reliably was the reason the developers of Anthropic's browser-use-demo consulted Microsoft Playwright's code while debugging. The demo, found in anthropics/claude-quickstarts, lets Claude automate a web browser through Playwright. What came out of that work was a set of methods that emulate clicks. Because they were written with Playwright's implementation as a reference, the demo's changelog records them under 9/23/25 as a modification to `browser_use_demo/tools/browser.py`.